"The assistant often recommends incompatible fish," reads a change proposal for an aquarium-care app on the Claude API. The developer has hundreds of trace files and no pointer to the ones behind that claim.

Eval hill-climbing requires checkable evidence from the analyzer subagent that proposes each round's change. For every trace it cites, the analyzer quotes the relevant lines verbatim and appends the trace file path, which follows this pattern:

```
<vN>/traces/<case_id>_rep<k>.json
```

Here `<vN>` is the variant directory, `<case_id>` is the eval case and `<k>` is the rep, the repeat run of that case. A citation could be `v2/traces/tank_14_rep1.json` next to the exact sentence that paired the two fish. The developer opens that file and confirms the failure. Only train-split traces are read or cited, and the rationale is saved to `vN/change.md`.